**Q: Code's saved, SDK's installed, I'm signed in. How do I launch the Claude quickstart program?**

That depends on the language you followed in the Claude API quickstart. From the project directory, use the matching command:

```bash
python quickstart.py    # Python
npx tsx quickstart.ts   # TypeScript
dotnet run              # C#
go run .                # Go
```

The Python and TypeScript commands name the file directly, `quickstart.py` and `quickstart.ts`. The other two name no file: the C# code lives in `Program.cs`, and the Go code lives in `main.go`. Keep the dot in `go run .`, as it is part of the command. Each program sends its question to `claude-opus-5-6` through the Anthropic SDK and prints the text blocks of the reply to the terminal.